**Design note: where each instruction goes in a Claude Fable 5.1 research agent**

An agent on the Claude API needs several kinds of guidance, and each has a suitable location. One constraint shapes the layout: the API's prefix check passes a thinking block only while the system prompt, tools and messages before it stay unchanged.

**System prompt, written before the session starts.** The quotation example lives here: one sample request, a correct summary and the reason it is correct. It counters the tendency of Claude Fable 5.1 to reproduce document passages unmarked more often than Claude Fable 5. Any placeholder line such as `[web_search: ...]` in the example gets the name of the agent's own tool, which signals templated tool output and not text for the model to print.

**User message.** Style guidance about density is best placed here, with the system prompt as the alternative. Claude Fable 5.1 writes with few stock phrases and little unexplained jargon, yet its sentences can run longer and its paragraphs break less often than those of Claude Fable 5. The instruction defines mannered prose as metaphor and flourish standing in for direct statement and asks for the literal phrase when one exists. "Please remove all mannered prose." is a brief version that tends to work.

**Turn-scoped system message (beta).** Reminders repeated every turn are appended as `role: "system"` entries with `clear_at: "next_user_message"`, under the `mid-conversation-system-clear-at-2026-08-21` header. The API clears old copies, so the agent never injects and deletes text.

**Mid-conversation system message.** A change to instructions or tools during the session is sent this way. The `system` and `tools` parameters are not rewritten.